To decide when Claude should look in Jira, the developer of a firmware team's chat assistant has started writing a keyword filter for words like "search" and "ticket". The assistant runs on `claude-opus-5-6` with a remote Jira tool server attached.

The MCP connector (beta), which attaches remote Model Context Protocol (MCP) servers to Messages API requests, does not depend on such keywords. With a server connected, `claude-opus-5-6`, like the connector's other supported models, calls a tool when the user's request maps to that tool's described capability. The mapping can be explicit, as in "search Jira for open bugs". It can also be implicit: with a Jira server attached, "what's blocking the release?" leads to a tool call without naming Jira.

If the assistant reaches for tools too eagerly or too rarely, the system prompt can steer how readily it calls them.